Whom do you contact when your organization wants to run Claude Managed Agents as a self-hosted deployment? Your Anthropic account team handles requests for that access. Where one of your Claude Console organizations has been granted it already, signing in to the Claude Console and switching to that organization is the route to take.